Anthropic's self-verification prompt for long Claude Fable 5 runs is two sentences long:

```text
Establish a method for checking your own work at an interval of [X] as you build. Run this every [X interval], verifying your work with subagents against the specification.
```

Sentence one has the model devise its own checking method. Sentence two makes that check recur and assigns it to subagents, with the specification as the standard. The bracketed placeholders `[X]` and `[X interval]` are for the cadence you choose.